**Effort: top-level versus per-message, measured against the cache**

Effort can be changed at the top level of a Messages API request or per message, and the two treated the prompt cache differently on October 20, 2026. Anthropic used a cached conversation of about 101,000 tokens. The top-level change read the 20,000-token system prompt and wrote 81,000 tokens; it went to `low` on Claude Fable 5.1 and Claude Sonnet 5.5 and to `high` on Claude Opus 5.5 and Claude Haiku 5.5. The per-message change read all 101,000 tokens and wrote none, matching an unchanged request. The test used the 5-minute cache and adaptive thinking.